**Q: We have lots of KMS keys in this AWS account. What limits the roles that the Enterprise Frontier Safeguards setup file creates?**

Two limits apply to the roles for customer-owned storage on Amazon S3 with Enterprise Frontier Safeguards (in beta). The first is scope: each KMS permission that the roles hold applies only to the KMS key that the setup file creates for your bucket, so those permissions don't extend to your other keys. The second is the path: `kms:GenerateDataKey` and `kms:Decrypt` carry the `kms:ViaService` condition for Amazon S3 in your bucket's region. A role can therefore encrypt and decrypt with the key only through Amazon S3, not by calling AWS KMS itself.